Amara, a bioinformatician, has a short list of gene symbols from an experiment. She needs the matching proteins, notes on what they do, and identifiers she can carry over to other databases, and she has been hunting them down one website at a time.

The ChEMBL connector in Claude includes a tool for this job, `target_search`. It queries biological targets, meaning proteins, enzymes, and receptors, in EMBL-EBI's ChEMBL database. A search can start from the target's name, its gene symbol, or an organism. The results provide protein accessions, Gene Ontology annotations (standardized descriptions of what a gene product does), and cross-references to UniProt and other databases. After connecting ChEMBL under Settings > Connectors, Amara can give Claude a symbol such as EGFR or BCL2 and ask for the target's details.